**Decision guide: what Claude Code does with a broken stream, by how far the response had progressed**

Work out how much Claude had produced when the stream failed, then read the matching case.

**Nothing had completed, and a stream event was dropped, duplicated or damaged.** Claude Code re-sends the request without streaming. If `CLAUDE_CODE_DISABLE_NONSTREAMING_FALLBACK` has disabled that fallback, the turn ends with `API Error: Content block not found` (dropped), `API Error: Content block already closed` (duplicated), or `API Error: Stream event unreadable` or the parser's raw error (damaged).

**Only thinking had completed, with the same kinds of bad event.** Claude Code re-issues the request. Should the new streams break in the same manner, expect `Part of the response never arrived and no response was produced. Try again.` or `The response stream was malformed and no response was produced. Try again.`

**A text block or tool call was complete, or one had started after thinking finished.** A repeat request might run tool calls twice, so Claude Code preserves the completed output and adds `The response above may be incomplete.` In an interactive session, reply with `continue`.

**The session is non-interactive, and the cut-off response in the main conversation has text but no tool calls.** The turn carries on from the partial output, and the notice shows only after those continuations run out. Non-interactive sessions include `-p` runs, Agent SDK runs and cloud sessions.

**The response was already finished.** A server error, dropped connection or stall at this stage costs nothing: the full response stays and the turn ends normally. Before v2.1.222, a drop or stall here produced the notice and an error.